Showing that a change made a Claude API application faster takes several decisions: which values to log, how to use percentiles, how to set two versions against each other, and whether to use the probe script, which times one request shape with the app not running. Comparisons are made within one run, on the same tasks and from the same client, since latency varies with traffic load and time of day. In the claude-api skill's `latency-optimize` workflow, these timing topics are gathered in `shared/latency-optimization/measuring.md`.